# Runbook: release a new researcher prompt, then retire a prototype agent (Python SDK)

This procedure is for Claude Managed Agents, a beta feature (header `managed-agents-2026-04-01`); some agent behavior differs on Amazon Bedrock. It assumes three agents, each a versioned configuration: `researcher`, `planner` and an unused `prototype`. The `planner` delegates to `researcher` by naming it in `predefined_agents`, a list found under `subagents` and under `workflows` in the `multiagent` block. `client` is the Python SDK client.

**Step 1. Update the researcher.**

```python
updated = client.beta.agents.update(
    researcher.id,
    version=researcher.version,
    system="You are a research agent. Cite every claim.",
)
```

**Step 2. Treat the planner as unchanged.** Editing `researcher` does not touch any agent that lists it. The `planner` goes on referencing the same researcher version as before.

**Step 3. Update the planner's list.** Send an update to `planner` whose `predefined_agents` list references the new version. The referenced version gets set at two moments only: when the planner is created, and when an update to the planner includes that list. An entry without `version` picks up the latest version at that instant and then stays put, so this step is needed again after the next researcher release.

**Step 4. Confirm that the prototype is finished with.** Archiving cannot be reversed. Sessions already running on the prototype carry on, but no new session can reference it, and the agent becomes read-only.

**Step 5. Archive it.**

```python
archived = client.beta.agents.archive(prototype.id)
print(f"Archived at: {archived.archived_at.isoformat()}")
```

The response records the archive time in `archived_at`. The same field is `archivedAt` in Java and PHP and `ArchivedAt` in C# and Go.